The Make plugin for Claude lists just two tools each for Make connections and Make teams. For connections they are `connections_list` and `connections_get`; for teams they are `teams_list` and `teams_get`. Its Claude marketplace listing shows no create, update or delete tool for either object type, unlike scenarios and data stores, which do have such tools.